**We start Claude Code on SSH hosts through a wrapper launcher. Does Claude Desktop's `refuse` cover that?**

It depends on the launcher. With `claudeCodeProcessWrapperEnabled` on, a session through a launcher that locates Claude Code itself gets no sandbox settings from your Claude Desktop policy, whatever `parentSettingsBehavior` says. The only way to require a sandbox for it is a Bash sandboxing policy in Claude Code's own policy, which applies to every Claude Code that reads it.

`sshHostSandboxUnavailable` set to `refuse` does apply through a launcher that the host's managed settings name in `processWrapper`, where all of these hold:

* Those settings set `parentSettingsBehavior` to `"merge"`.
* No server-managed or gateway settings apply.
* The launcher passes its arguments on.